An admin on a seat-based Claude Enterprise plan has one setup step in claude.ai Organization settings: flipping the toggle labeled **Turn on usage credits** or **Enable extra usage**. If the toggle won't turn on, help comes from the organization's primary owner, an organization owner, or the Anthropic account team. Organizations on a usage-based Enterprise plan skip this step. Usage credits are turned on this way because the Spend Limits API requires it of seat-based plans.